**Reading the launcher version cards in Claude Desktop on 3P**

Claude Desktop on 3P can start Code sessions through a corporate launcher, an organization's own program for starting Claude Code, on macOS and Linux devices and SSH hosts. When the launcher runs a Claude Code version that Claude Desktop doesn't accept, no session starts and a card explains why. The card's title indicates what happened to the process, and these are two of the titles you can see.

| Card title | What the launcher ran | How the process ended |
|---|---|---|
| `Your organization's launcher started a different Claude Code version` | A version that starts but isn't accepted | Claude Desktop stopped it |
| `Your organization's launcher didn't start Claude Code` | A much older version | It exited at once on its own |

**If the title says "started a different Claude Code version"**, Claude Code got far enough to run. Claude Desktop rejected the version and ended the process.

**If the title says "didn't start Claude Code"**, consider age as the cause. Claude Desktop passes options to Claude Code, and a much older version may not know one of them. That version can quit immediately, which is how an outdated copy of Claude Code ends up producing this title.

**If the title includes a host name**, the session runs over SSH. Claude Desktop adds the host to the title of these cards for SSH sessions, which tells an administrator whose launcher to inspect. On a macOS or Linux SSH host, the launcher is named in the host's Claude Code `managed-settings.json` file or `managed-settings.d` folder.

Both titles lead to the same launcher requirement: run the Claude Code engine at the path that Claude Desktop passes, not another copy.